**Can the Google Search Console – Automations.app plugin summarize my search numbers from an exported file, or is that not supported?**

An export works. The skill for this is `gsc-performance-baseline`, and the plugin's listing in the Claude marketplace says it uses "a Performance export or authorized report", so either input is accepted. From that data the skill summarizes four Search Console metrics: clicks, impressions, CTR (click-through rate) and average position. It reports them over comparable periods. The skill covers summarizing; investigating a decline in clicks or impressions is the job of a different skill in the same plugin, `gsc-click-drop-diagnosis`. Both are among the 12 read-only skills that the plugin provides.